# Worked Example: Mapping a Migration onto Grok Build

Suppose a software team has an app that runs on Mac, Windows and Linux, a long backlog, and a migration to finish. The team includes engineers, a product manager (PM) and a designer. It talks in Slack and records its work in an issue tracker. The steps below match those circumstances to what the Claude Marketplace listing says about Grok Build, an AI coding platform.

1. **Keeping existing tools.** The listing says that Grok Build works on desktop, on mobile, in Slack and in the issue tracker that a team already lives in. It adds a wider claim: "If it's in your toolchain, Grok Build can use it." By that description, this team would reach the platform from places where it already works.

2. **Gathering the roles.** The engineers, the PM and the designer would meet in Projects, Grok Build's workspace for multiple agents and multiple teammates. Projects gives those three roles a single shared space and shared context for building side by side with agents.

3. **Running the migration.** Cloud agents, according to the listing, plan and clear a backlog in parallel and scale to the size of the work. Their virtual machines (VMs) cover Mac, Windows and Linux, the same three systems that this app targets. The listing claims that with those VMs the agents can take on any migration or work on any app.

4. **Matching models to requests.** The team's requests would not all have to go to one model. The listing describes each request being routed to the best model for that task, with intelligence weighed against cost.